A student building her first Claude Code plugin finds that a protected environment variable cannot be changed during a session. She wonders whether changing it at startup, while plugins are still loading, would get in before any check.

It would not. Claude Code's sec-default mod, which refuses a person's plugin writes to pinned variables (those an organization sets in managed `env` and a fixed set of names), is already in the path during a load. From the first plugin's admission until the whole set serves, an operation a plugin makes is raised through the plugins admitted so far, with sec-default first. That includes an operation the plugin left running between the load's steps. A `$.env.set` on a pinned variable from her `plugin.register` hook is therefore refused then, just as at any later time.